An agency runs Claude-powered iOS apps for a dozen retail clients, spread over several workspaces. One shopping app appears to be compromised, and the on-call engineer must find its registration and shut it off.

The registration is an App Attest app integration, the record that lets an iOS or macOS app obtain Claude API tokens. She revokes it in the Claude Console:

1. Go to the App integrations page, `platform.claude.com/keys/app-integrations`.
2. Locate the integration. The list spans all workspaces in the organization, and the **Workspace** column names the one each integration belongs to. Choosing the client's workspace in the **Workspace** filter shortens the list.
3. Open the **More actions** menu (three dots) at the end of the row, select **Revoke**, and confirm.

Because revocation is permanent, she verifies the row before confirming.